**`mcpdo connections/list` and `connections/show`**

`mcpdo connections/list` shows the open connections and tags each one with its protocol era, `[legacy]` or `[modern]`. `mcpdo connections/show <name>` describes a single connection: the negotiated protocol version, server info, capabilities and, when the server was probed, its supported-versions list. Both commands belong to `mcpdo`, the experimental Model Context Protocol (MCP) client in the `@modelcontextprotocol/inspector` package.

```bash
mcpdo connections/list
mcpdo connections/show my-server
```